# Decision guide: `managed-mcp.json`, `managedMcpServers`, or both

Administrators have two ways to hand MCP servers to Claude Code users. They differ in what happens to everything else.

| | `managed-mcp.json` | `managedMcpServers` alone |
| :- | :- | :- |
| Control | Exclusive | Additive |
| Servers users configure in Claude Code | Don't load | Keep loading |
| `--strict-mcp-config` | Exits at startup | Omits provided servers and every other configured server |

**Choose `managedMcpServers`** when people should receive your remote servers on top of their own. This managed setting needs Claude Code v2.1.259 or later, and earlier clients ignore it. Per-run flags keep their ordinary meaning. A user who passes `--mcp-config` with a server of the same name replaces yours for that run, and that replacement is checked against the `allowedMcpServers` allowlist.

**Choose `managed-mcp.json`** when you want a fixed set, and plan for the side effects. While a file that Claude Code can read and parse is deployed, `--mcp-config` on a workstation makes Claude Code exit at startup. The built-in Claude in Chrome server is also blocked by default in terminal sessions: the extension install prompt is withheld, Chrome-by-default sessions start without Chrome and give no warning, and `claude --chrome`, run by a user who could otherwise use it, exits with an error naming `allowClaudeInChromeWithManagedMcp`, the device-level managed setting that restores it on v2.1.282 or later.

**Deploy both** when you want exclusive control and also deliver servers through managed settings. Claude Code then loads the two sets together. If a name is defined in each, the entry in `managed-mcp.json` is the one used. The two flags follow the exclusive-control behavior in this case, so the per-run replacement described above is not available.